**Seeing the JSON-RPC method without parsing the body**

Load balancers, gateways and observability tools often need to know which operation an HTTP request performs before they read its body. In Model Context Protocol (MCP) revision 2026-07-28, the Streamable HTTP transport meets that need by having the client repeat the JSON-RPC `method` value in a header on every request. The name of that mandatory header is `Mcp-Method`. Below, the header and the body's `method` field hold the same string (other required headers and body fields are not shown):

```http
POST /mcp HTTP/1.1
Mcp-Method: tools/call

{ "jsonrpc": "2.0", "id": 1, "method": "tools/call" }
```